Three symptoms on a new or freshly updated self-hosted Agent Proxy for Claude Code can share one origin. For an `agent_proxy_mitm_handshake_failed` log line, begin by confirming that the program trusts the interception certificate authority. For a 403 from a host, where a firewall in front of the host is one cause, verify the request's credentials first. For a 502 with `target TLS handshake failed`, start by excluding the certificates that the proxy trusts. If those checks pass, a server, firewall, TLS-inspecting device, or program in the session may be refusing the proxy's TLS key exchange.